**Q: While drafting the proof, can the `/math-proof:siege` judge send out as many follow-up questions as it likes?**

No, the math-proof plugin's `/math-proof:siege` skill caps them in two ways. These follow-ups are called extra queries, and the judge sub-agent may write them when the brief (its instructions) for a draft or refine step allows it. In such a step it may write up to 3 files named `DIR/extra_q{k}.md`, where `DIR` is the run directory and `k` takes the next unused numbers. The whole run also has a budget of 10 extra queries: once `DIR/extra_q10.md` exists, no more may be written, and the briefs tell the judge so.